**Keeping an agent definition portable across providers**

Moving a self-hosted Claude Managed Agents server from the Claude API to Amazon Bedrock, Google Cloud or Microsoft Foundry needs no edit to an agent's definition, provided that the new provider serves the agent's model. Translating the model's name is the server's job. One case may take extra setup: if the model came out after your server's release, you might have to add it in the server's settings. The name that agents carry under every provider is the Claude API ID, for example `claude-opus-5-6`.